Diego's script fetches a role's permissions and then loops directly over the parsed response. It fails because he assumed that the body was a bare list.

The Claude API endpoint List Compliance Role Permissions returns an object with three top-level fields. `data` is an array of permission objects, `has_more` is a boolean, and `next_page` is either a string or null. A 200 response has this shape:

```json
{
  "data": [
    {
      "action": "claude_code",
      "resource_id": "a1b2c3d4-e5f6-4789-a012-3456789abcde",
      "resource_type": "organization"
    }
  ],
  "has_more": true,
  "next_page": "cGFnZV90b2tlbl9leGFtcGxlXzE3MzQ1Njc4OTA="
}
```

Diego fixes the script by looping over `data`. He also declares `next_page` as nullable in his response type, since a string is not always present.